**What `stop_reason == "refusal"` says once `fallbacks` is in use**

`stop_reason` reports why generation ended. On a Claude API request carrying the beta `fallbacks` parameter, a final value of `"refusal"` covers the entire chain: the requested model declined and so did the fallback. No rescue took place, so the refusal branch must stay in the code. In Python:

```python
response = client.beta.messages.create(
    model="claude-fable-5-2",
    max_tokens=16000,
    betas=["server-side-fallback-2026-07-01"],
    fallbacks=[{"model": "claude-opus-4-8"}],
    messages=[{"role": "user", "content": "..."}],
)
if response.stop_reason == "refusal" and response.stop_details:
    print(f"Category: {response.stop_details.category}")
```